`nearby_blocks` is a field in the `GET /state` response of the Agent Battle bot server, the mineflayer Minecraft bot in anthropics/cwc-workshops. It lists blocks within 16 of the bot, each with a name, a position and a distance. The list is deduplicated to one entry per block type, keeping the nearest, so that the state payload doesn't blow up with hundreds of stone entries.

```jsonc
"nearby_blocks":   [{"name","pos","distance"}],   // within 16, dedup by name (nearest)
```